**`--allow-account-switch` for `claude -p`**

The `--allow-account-switch` flag lets `claude -p` continue a Claude Code session that belongs to another account or API key. An environment variable has the same effect:

```
CLAUDE_CODE_DISABLE_ACCOUNT_DIALOG=1
```

With neither one, `claude -p` stops before continuing such a session. That stop was introduced in Claude Code 2.1.341 on December 9, 2026, and was described at the time as rolling out.